# Decision guide: will async tools fit an existing Claude Managed Agents setup?

Async tools in Claude Managed Agents (beta, header `managed-agents-2026-04-01`) work with permission policies, session budgets, subagents and advisors, workflow runs, defined outcomes, MCP servers, self-hosted sandboxes, session webhooks, web fetch, scheduled deployments and OpenTelemetry spans. Several of these carry conditions, and the questions below cover some that can affect a design.

**Do you run a self-hosted sandbox?** Update your worker first.

**Does your service depend on session webhooks?** They are supported, but a call might get no webhook. A service that expects one webhook per call needs to change.

**Does the agent consult an advisor model?** The consulting thread stays `running` while it gets advice, and a message can wait for that advice. Async tools don't apply to the advisor's own thread.

**Do you define outcomes?** An outcome evaluation doesn't start until the turn ends. A `user.define_outcome` event that you send while the session is `running` also waits for the end of the turn. The same event gets a 400 error at `requires_action`, so check the session's state before sending it. Like an advisor's thread, the thread of an outcome evaluation is outside the reach of async tools.

**Do you need MCP calls that outlast the usual MCP tool time limit?** Those calls can run as MCP Tasks, and this feature requires a session with async tools. The MCP server must also support the MCP Tasks extension and protocol version `2026-07-28`. Check with whoever maintains the MCP server, since that server determines which calls become MCP Tasks.